A junior developer runs a practice agent for the first time and finds that it can only talk. Whenever it needs a fact, he has to find the information himself and paste it into the conversation. He wants to see how an agent fetches things on its own.

Stage 1 of the guided demo in the Agent SDK Workshop (anthropics/agent-sdk-workshop) shows this step. The demo runs one agent on one task across four stages, and at stage 0 the agent has no tools. To reach stage 1 he flips the `ENABLE_TOOLS` switch in `config.py` and runs `./workshop demo` again. The switch brings in two primitives, or building blocks, of the Claude Agent SDK for Python: `@tool` and `mcp_servers`. With them the agent can look things up. The workshop's tools are backed by local mock data, so he needs no external service to try it.